Tickets are piling up for Kofi, a helpdesk lead at a retailer: developers' prompts in Claude Code are refused, and telling them to restart changes nothing.

The refusal, in Claude Code v2.1.314 or later, comes from a policy conflict. Server-managed settings (Team and Enterprise plans) are the selected source, so the `apiKeyHelper` in each machine's managed settings file or MDM policy isn't in effect. It affects sessions that would use a saved claude.ai login when the machine policy turns on a cloud provider or any source sets a non-Anthropic API address, and the server-managed settings set no helper and don't name Anthropic's address.

Any one of three changes clears it:

- Keep the helper and its API address in effect.
- Name Anthropic's API address in the server-managed settings, which takes an Owner or Primary Owner.
- Remove the helper from the machine's policy.